**`enduserAttribution` replaced by `endUserAttribution` (Claude Desktop)**

`enduserAttribution`, with a lowercase "u", became an unrecognized key in Claude Desktop v2.37337.1 (2026-10-13), so its setting no longer applied and its deprecation notice no longer appeared. The replacement is `endUserAttribution`. Until the new key was set, end-user attribution was on. One exception held in the Windows registry: names there ignore case, so the former name still read as `endUserAttribution`.